Tomás maintains a large, old codebase for a regional bus operator. He wants to hand a model a great many files at once, and he also wonders whether he must switch on the model's thinking feature before asking hard questions.

Anthropic's announcement of Claude Fable 5 and Claude Mythos 5 covers both points. Each model has a 1M token context window. The context window is the amount of text, counted in tokens, that a model can work with at one time, so one million tokens is the figure Tomás should measure his files against.

As for thinking, both models have adaptive thinking always on, so there is nothing for him to turn on. These two specifications are identical for `claude-fable-5`, which is open to all customers, and `claude-mythos-5`, which goes to Project Glasswing participants.